# One project, several rows, two ID formats

A row in a Usage and Cost Analytics API report doesn't always correspond to one whole project. In reports by project and project tag (beta, header `analytics-usage-cost-2026-08-24`), repetition is expected, and the project ID together with the tag value shows why it occurs.

The simplest repetition comes from the request itself. Setting `time_bucket_width` (java, php: `timeBucketWidth`; csharp, go: `TimeBucketWidth`) splits the range into periods, and grouping by an additional dimension splits it into combinations. Each period or combination becomes a separate row that carries the same ID and the same tag value.

A second kind of repetition involves the ID. After a project is upgraded, reports can list it under a `claude_proj_` ID and also under a `chan_` ID. The prefix determines where the project's name comes from.

For a `chan_` ID, the right call is Get Project Usage; Get Chat Project Usage is the wrong one. The `project_name` field (java, php: `projectName`; csharp, go: `ProjectName`) comes back `null` in three cases: the project is private, it was deleted, or it has no name. Python shows this as `None`, Ruby as `nil`, Java as `Optional.empty()`, and Go as `""`. Such IDs might never be matched to a name.

For a `claude_proj_` ID, Get Chat Project Usage supplies the name, with one condition. It omits any project that had no chat activity between `starting_date` and `ending_date`. When the project's chats took place outside those dates, a wider range can bring the name back. January 1, 2026 is the earliest date on which that range can begin.